# Code review: a key rotation script for self-hosted Claude Managed Agents workers

The script under review replaces an environment key, the credential that a team's own workers use to poll a self-hosted Claude Managed Agents server on Kubernetes.

```bash
echo "$ANTHROPIC_API_KEY" | ./cma-server-admin revoke-key \
  -base-url http://127.0.0.1:8400 -env "$ENV_ID" \
  -key-id "$OLD_KEY_ID" -key-file -

echo "$ANTHROPIC_API_KEY" | ./cma-server-admin mint-key \
  -base-url http://127.0.0.1:8400 -env "$ENV_ID" -key-file - 2>/dev/null
```

**Tool choice: correct.** The team created this key, and the Helm charts renew only the key they made themselves. `cma-server-admin`, found at the top of the release archive, is the way to replace it.

**Order: blocking.** The script revokes first. Any worker still on the revoked key gets a `401` error and gives up the session it was serving. The order must be mint, move the workers, revoke.

**Missing step: blocking.** Nothing moves the workers. After minting, each polling process needs the new key in `ANTHROPIC_ENVIRONMENT_KEY` and a restart. `revoke-key` runs only when no worker uses the old key.

**Discarded output.** `mint-key` reports the new key's ID and expiry on standard error, so `2>/dev/null` throws both away. Remove the redirect.

**Unset variable.** `OLD_KEY_ID` is never filled. The `list-keys` command shows the ID, which looks like `etok_01AbCdEfGhIjKlMnOpQrStUv`, and takes the same `-base-url`, `-env`, and `-key-file` flags.

**Connection.** Piping the server API key from `ANTHROPIC_API_KEY` with `-key-file -` is right. The address `http://127.0.0.1:8400` relies on a running port-forward. If the script's host reaches the server at another address, pass that as `-base-url` and drop the port-forward.